**When to test retail AI for accessibility**

Accessibility testing belongs in the pilot phase of an AI project, not at some later point as an afterthought. The tools concerned are voice assistants, product recommendation interfaces and AI chatbots, each of which has to support keyboard navigation, function with screen readers and satisfy accessibility standards. Anthropic gives this guidance under the heading of ADA/WCAG compliance in its Enterprise AI Transformation Guide for Retail.